`input_json_delta` is the delta type that carries a web search query in a streamed Claude Messages API response. After the `server_tool_use` block (the search call) starts, `content_block_delta` events of this type each deliver a `partial_json` string, and the first may be empty. Joined in order, the strings form JSON such as `{"query": "weather NYC today"}`, complete by the time `content_block_stop` arrives.

```sse
event: content_block_delta
data: {"type":"content_block_delta","index":1,"delta":{"type":"input_json_delta","partial_json":"{\"query"}}
```